Dmitri maintains build infrastructure and wrote a script to stop force pushes in Claude Code. It prints a warning and exits with code 1, yet the push is not prevented.

His script is a hook, a shell command Claude Code runs automatically on an event, and a hook's exit code determines the basic outcome:

- Exit code 0 means success. Stdout is either processed for JSON or added to context.
- Exit code 2 means a blocking error. Stderr becomes the error message and the action is prevented.
- Any other exit code is a non-blocking error, with stderr shown in verbose mode.

Code 1 falls in the last group, which explains why nothing was stopped. To block the push, Dmitri's script has to exit with code 2 and write its explanation to stderr, since that text becomes the error message.